**Does a validation job need write access?**

It does not. A job that only checks plugin marketplace content sends `POST` requests, a method that usually calls for the write scope in the Claude Enterprise Plugins API, but `validate_repository` and `validate_archive` are satisfied by `read:plugins` as well as by `write:plugins`. The same `read:plugins` scope covers listing marketplaces and fetching one. Write access becomes necessary once the job changes a marketplace's default installation setting, which requires `write:plugins`. Enterprise Admin API keys limited to `read:org_audit` or `read:compliance_org_data` are unable to validate.